Priya, a data analyst at a company with several Slack workspaces, wants to count how much of Claude's Slack work happens in each one. She has been guessing from channel names.

The Compliance API's List remote sessions endpoint (`GET /v1/compliance/apps/sessions/remote`) records this directly. Remote sessions are Cowork sessions that run in Anthropic-managed cloud environments. For a Claude Tag session, one started in Slack with `product_surface` set to `claude_tag`, the `slack` object describes the conversation, and `slack.workspace_id` says where it lives. The value is usually Slack's workspace identifier, such as `T0123ABCD`. When the conversation is recorded under a Slack Enterprise Grid and not one of its workspaces, the value is the Grid's identifier, such as `E0123ABCD`. When neither is recorded, it is null.

Priya's report therefore needs rows for workspaces, Grids and unknowns. The whole `slack` object can also be null, and it is always null on the messages endpoint.